A logistics firm runs a self-hosted Claude Managed Agents server on Kubernetes, where agents read scanned delivery notes. The platform team is moving from one Amazon S3 bucket to a newly created one, and someone asks whether last quarter's scans will stop working once the setting changes. Another engineer has already drafted a change that revokes the server's permissions on the old bucket.

The scans were uploaded through the Files API (in preview on self-hosted servers), and the bucket is its file store, the place that holds file contents. Files remain in the first store they were saved to. After a change of store, the server can still read an earlier bucket, provided that it has access to that bucket.

The team can therefore name the new bucket as the store, but it should keep the old bucket and drop the change that revokes the server's access.